Omar writes the onboarding script for a customer support team. It should prepare each team chat channel for Claude, but some channels were prepared by hand earlier, and the script may be rerun after a failure. He worries about duplicates.

The Claude beta API's Set Up Slack Channel endpoint sets a Slack channel up for Claude Tag and returns the channel with its identifier:

```
POST /v1/organizations/claude_tag/slack_channels
```

Repeating the request is safe. When a channel is already set up, the existing channel comes back, and this holds however the setup happened: in claude.ai, through Claude's first use in the channel, or through an earlier request. Omar's script can call the endpoint for every channel and record the identifier from each response.